**Your second attempt should also start from nothing**

After one pass through your Claude connector's live listing, you have the connector installed, an account in your product, and a logged-in browser. A new user has none of these, so undo all three before trying again: take the connector out of Claude, delete that test account, and log out. A pass that failed calls for one more action, which is asking Anthropic support to switch off the dialog box until you've fixed the problem. That dialog box offers **Continue with Claude**, part of the beta sign-up from your connector.